**A script in my Claude Managed Agents session (async tools, beta) has a call waiting on me. If I take that tool away from the agent, does the script die?**

No. On the primary thread, you can update the agent's tools and remove the tool of a waiting call. The server closes that call, the script receives the error, and the script carries on. Because it resumes, the session can move to `running` even though you sent no event.

The close isn't always immediate. It can be deferred until the thread next runs, for example after your next `user.message`. During that gap, sending a confirmation doesn't allow the call.